A team that wants to run Claude's managed agents on its own server begins by getting in touch with its account team at Anthropic. That contact is how organizations ask for access to the product called self-hosted Claude Managed Agents. Members of an organization that already has access in the Claude Console can instead log in there and switch over to that organization.